`allowManagedHooksOnly` or `disableAllHooks`, set to `true` in the Claude Code managed settings on an SSH host, keeps the hooks of plugins that Claude Desktop copied from the user's device from running on that host. The plugins themselves still load in the remote session, along with their MCP servers and skills. Other hooks on the host are affected too: those that users set up there, such as alert hooks, stop, and so do the hooks of plugins that users installed on the host.